Resumable Messages, a beta feature of the Claude API, affects how a paused batch request that uses server tools is continued. A batch result ends with `stop_reason: "pause_turn"` when the server-side agentic loop reaches its per-turn iteration limit. If the request enabled Resumable Messages, continue that result in a later batch, and send its resumption token together with the paused content.